**What does February 1, 2027 mean for ZDR on Claude Opus 5.6?**

*Saw the date in a planning ticket, no context. We offer zero data retention to business customers through our platform.*

It sets the moment at which eligibility counts for that model. For Claude Opus 5.6, an end customer must be eligible when you first serve them with zero data retention (ZDR) on or after February 1, 2027. Eligible means they have a direct agreement with you and meet Anthropic's eligibility criteria.

The general rule is that an end customer who was eligible when first served with ZDR stays eligible even after coming off Anthropic's list, unless Anthropic says otherwise. With Claude Opus 5.6, the service that matters is the first one with ZDR on or after that date.